**List Project Tag Values**

List Project Tag Values is one of the Claude API's beta Organization endpoints. A project tag key has a list of values, and this `GET` request returns the values on the list of the key identified by `{project_tag_key_id}`. The results are ordered by each value's lower-case form.

```
GET /v1/organizations/apps/project_tag_keys/{project_tag_key_id}/values
```